A manuscript-editing tool works through an entire novel in one very long conversation with Claude. Its logs show a loop: a follow-up fails with a 404, the tool resends everything successfully, and the very next follow-up fails the same way.

The tool uses message threads, in beta on the Claude Messages API. Normally `thread_not_found` is fixed by a replay, meaning a new create request carrying the full conversation, after which continue requests work again. When a continue request returns `thread_not_found` again right after a replay, the API may be unable to store that conversation. A very large conversation is one such case.

The developer should detect the second failure in a row and send that conversation without the `thread` field. Each request then carries the full `messages`, `system` and `tools` from the tool's own copy, as an ordinary stateless call to `POST /v1/messages`.